**Filling the model dropdown in a no-code bot builder**

A no-code builder lets shop owners attach actions, such as checking gift card balances, to a chatbot. Its developer wants the model dropdown to offer only Claude models that can call those actions.

The actions are tool definitions, sent in the `tools` parameter of a Claude Messages API request. These models support them:

| Family | Model IDs |
| --- | --- |
| Fable | `claude-fable-5-2`, `claude-fable-5-1`, `claude-fable-5` |
| Mythos | `claude-mythos-5-2`, `claude-mythos-5-1`, `claude-mythos-5`, `claude-mythos-preview` |
| Opus | `claude-opus-5-6`, `claude-opus-5-5`, `claude-opus-5`, `claude-opus-4-8`, `claude-opus-4-7`, `claude-opus-4-6`, `claude-opus-4-5-20251101` |
| Sonnet | `claude-sonnet-5-6`, `claude-sonnet-5-5`, `claude-sonnet-5`, `claude-sonnet-4-6` |
| Haiku | `claude-haiku-5-5`, `claude-haiku-4-5-20251001` |

That makes twenty dropdown entries across five families. Two IDs end in a date, `claude-opus-4-5-20251101` and `claude-haiku-4-5-20251001`, and the builder should store them in full as the value of `model`.